`allowed_hosts` matching in Claude Managed Agents (beta) follows two rules for environments with `limited` networking. A bare hostname is exact: the entry `example.com` covers that one host and leaves `www.example.com` blocked. A wildcard covers subdomains only: `*.example.com` matches every subdomain, yet the parent `example.com` falls outside it. Covering both the parent domain and its subdomains therefore takes two entries, as in this Python SDK config:

```python
environment = client.beta.environments.create(
    name="example-site",
    config={
        "type": "cloud",
        "networking": {
            "type": "limited",
            "allowed_hosts": ["example.com", "*.example.com"],
        },
    },
)
```